**A tag value is fixed when the usage occurs**

In the Usage and Cost Analytics API, Claude Enterprise organizations can report spend by claude.ai project and by project tag. The capability is in beta, under the header `analytics-usage-cost-2026-08-24`. Claude Console organizations don't have these reports, and they use the same API to break cost down by workspace.

A project tag is a label with two parts: a tag key such as `cost_code`, and a value such as `CC-4410`. An organization applies it to a project in claude.ai or through the Admin API.

Three groupings are possible: by project, by project tag, or by both. Where usage has no project or no tag value, the report shows `null`. Take one month grouped both ways:

| Project | `cost_code` | Cost (USD) |
| --- | --- | --- |
| Market analysis | `CC-4410` | $864 |
| `null` | `null` | $500 |
| Contract review | `CC-4410` | $300 |
| Office move | `null` | $150 |

The table uses project names, although real rows carry project IDs. Dropping the project grouping leaves two rows: `CC-4410` at $1,164 ($864 + $300) and `null` at $650 ($500 + $150).

Usage is counted toward whatever value its project carried at the moment the usage occurred. Three edits therefore leave history untouched:

- **Setting a tag.** If Office move receives `CC-4410` after the month ends, its $150 remains under `null`.
- **Changing a value.** If Contract review moves to another code afterward, its $300 stays with `CC-4410`.
- **Removing a tag.** If Market analysis loses its tag afterward, the $864 is still reported under `CC-4410`.

Rerunning the month's report after any of these edits places the usage under the same values as before.